Updates to built-in tools like `bash` or `grep` reach Claude Managed Agents as a newly created toolset version, never as an edit to the existing one. A configuration that names a version therefore refers to a fixed set of tools:

```json
{ "type": "agent_toolset_20260401" }
```

This is the purpose of the `_20260401` suffix: it distinguishes this version of the static prebuilt toolset, `agent_toolset_20260401`.